A Resumable Messages pause adds no retention under zero data retention (ZDR). In this Messages API beta, the Claude API can pause a long turn and return a resumption token, which the client sends back with the complete blocks to continue. The reason for the lack of added retention is that the client is the one holding the token. The data retention requirements of the chosen model still apply.